`--offset` is an example of a flag that lets an agent request more information from an Agent Skill script whose output is limited by default. It supports predictable output size. Many agent harnesses, the programs that run an agent and its tools, automatically truncate tool output beyond a threshold (for example, 10-30K characters), which can lose critical information. A script that might produce large output should default to a summary or a reasonable limit and support such flags.